The fingerprints table that Anthropic publishes in its documentation, under the title Published key fingerprints, is the authority on which keys sign checkpoints of the Access Transparency log (beta). It sits outside the Compliance API, so the path that serves the log cannot alter it. Any key missing from the table is illegitimate, whatever `GET /v1/compliance/transparency_log/keys` returns. Compare each key you hold locally with it, whether the key came from an earlier API response or from tooling that pins it.